Spend caps by user, team and organization are one way to keep AI costs under control, and centrally enforced model access rules are another. Both are included in the cost-control best practices taught in a technical webinar on claude.com for teams that run Claude Code at scale. That webinar, available on demand, is "How to control costs and show ROI for Claude Code on Google Cloud".